`cma-server sched` lists and ends dynamic workflow runs in self-hosted Claude Managed Agents while no server is running. It matters after restoring a backup taken on release 0.20.0 or later, because the server resumes every run that was open when the backup was taken, and a resumed run can repeat its actions. End any run that must not continue before you start the server.